Screenwriters using a script-notes app can go back and reword their first message, and the app overwrites it in the stored history before calling the Claude API again. It also resends Claude's earlier thinking blocks. The request fails with `The block is bound to a different conversation`.

On a Claude model with preserved thinking, this error appears when a thinking block is sent back after a change to the system prompt, the tools, or a message that comes before the block. The overwritten first message is such a change. To get the current session moving again, drop the invalid thinking blocks and continue. To keep the error from returning, change how the app records revisions: append the writer's new wording as an update and leave everything already sent as it was.